Hannah builds internal tools for a retailer and has been asked to add user profiles to an existing app. Her draft request to Claude Code is one long paragraph mixing storage, API and interface work. For complex tasks, Anthropic recommends breaking the work into steps, which she can write as a numbered list in her terminal session:

```text
1. create a new database table for user profiles
2. create an API endpoint to get and update user profiles
3. build a webpage that allows users to see and edit their information
```

A second recommendation is to let Claude explore the code before any changes are made. Since the profiles will need a new table, Hannah can first send "analyze the database schema" so Claude understands the existing code, and then give the numbered steps.